Claude Skills, the packages of instructions, code and resources that extend Claude for specific tasks, include helper scripts that have already been tested and shown to work. Claude can use these scripts immediately rather than generating fresh code from scratch. The benefits are practical: Claude saves time by reusing an existing solution, makes fewer errors and returns more consistent results.